**Giving Claude Tag access to GitHub repositories**

An admin who wants Claude Tag to work with GitHub repositories might reach for the custom connector form and enter a token as a Bearer credential or choose one of the OAuth types. Repository access is not meant to be set up with a credential from that form. The intended route for GitHub repositories is the Claude GitHub App.